**Analysts asking Claude about data in Google Cloud**

At a market research agency, the analysts chat with Claude in a Slack channel and keep copying results out of Google Cloud by hand to show it. Devon, the cloud administrator, wants Claude to call Google Cloud APIs itself, with permissions he controls through IAM.

The **Google Cloud identity** connection type in Claude Tag's Federated agent access covers this. Claude's agent identity gets a short-lived token signed by Anthropic. Google Cloud accepts that token through a workload identity pool and issues an access token for the federated identity. If Devon names a service account, Claude's federated identity acts as that service account.

Devon configures Google Cloud to trust Anthropic's issuer and to confirm that each token belongs to his organization. An Owner, or an admin with full Claude Tag management permission, makes the connection in the console.